**Q: I'm new to this and assumed the Cashfree connector for Claude could only look things up. Can it actually create an order or a refund?**

Its tool list goes beyond lookups. The Cashfree connector on the Claude marketplace includes create_order and create_refund, along with tools whose names begin with "get." For orders, the listing shows create_order, get_order and get_order_extended. For payments, it shows get_payment_by_id, get_payments_for_an_order and get_payment_modes. Refunds have create_refund and get_refund. That makes eight tools across orders, payments and refunds, of which two are named for creating something and six for retrieving information.